**Since the second model can't see the abandoned text, resending it seems pointless. May I strip it from `messages`?**

Keep it there. With Resumable Messages (in beta on the Claude API, header `resumption-2026-10-08`), a refused turn that another model takes over contains a `fallback` block. Text from the refusing model with no tool result after it gets started again after that block, which leaves an earlier copy in the history. Every complete block goes back in `messages` as the API returned it, and a complete block holding that earlier copy is no exception. The one place to remove the earlier copy is your application's display. An incomplete block is a separate case: the other model never sees it, and you take it off the display too.